Who writes the ready-made tools that connect Claude to an outside service? Frequently the provider of that service does, by publishing an official implementation; a company like AWS might, for example, release one with tools covering its various services. Authorship is not limited to providers, though. Any person or organization can create an MCP Server, the component of the Model Context Protocol (MCP) that packages those tools.